**`OTEL_LOGS_EXPORTER`**

`OTEL_LOGS_EXPORTER` turns on OpenTelemetry log events for Claude Agent SDK applications. Log events are structured records, produced for each prompt, API request, API error, and tool result. Use the value `otlp`, together with `CLAUDE_CODE_ENABLE_TELEMETRY=1`. This signal works without `CLAUDE_CODE_ENHANCED_TELEMETRY_BETA`, the flag that traces require.

```python
OTEL_ENV = {
    "CLAUDE_CODE_ENABLE_TELEMETRY": "1",
    "OTEL_LOGS_EXPORTER": "otlp",
}
```